Low, medium, high, extra high, max: Boris Cherny reads each of these levels as a ceiling on how much thinking a model may use, not an amount it always spends. When Ramp engineer Austin Ray asked on Office Hours whether that explained placing dynamic workflows at the very end of the thinking dial, Cherny agreed and called them "just the next level." A dynamic workflow has Claude orchestrating subagents, and the Claude Code creator files it, along with those five settings, under test time compute.